Partner observability platforms provide ready-to-use integrations that monitor Claude API usage and cost with dashboards, alerting and analytics, without custom code.

- CloudZero is a cloud intelligence platform for tracking and forecasting costs.
- Datadog offers LLM Observability with automatic tracing and monitoring.
- Grafana Cloud has an agentless integration with out-of-the-box dashboards and alerts.
- Harness is a FinOps platform for cloud and AI cost management.
- Honeycomb provides advanced querying and visualization through OpenTelemetry.
- Tempo attributes usage and cost to Jira work items.
- Vantage is a FinOps platform for LLM cost and usage observability.